An instructor at a coding bootcamp, Adaeze, is preparing a lesson on Claude Code plugins. A student has asked what sets off the parts of a plugin that nobody types a slash command for, and she wants a precise answer for each part.

She finds it in the activation phase described by `component-patterns.md`, a reference in the plugin-structure skill of Anthropic's plugin-dev plugin. Activation is what happens when components are used, and three component types have their own triggers. Claude Code loads a skill when the task context matches the skill's description. It calls the matching hooks when an event occurs. It forwards a tool call to an MCP server when the call matches that server's capability.

Adaeze writes one trigger for each on the board: a description match for skills, an event for hooks, and a capability match for MCP servers.